A solar panel installer has an agent on Claude Managed Agents that reads inverter output from an MCP server protected by OAuth. The developer pastes in a token by hand and replaces it whenever it stops working.

Workload authorization grants, part of agent identity, remove that chore. They launched in beta for Claude Managed Agents on the Claude API on December 8, 2026. With them, an agent can call an OAuth-protected MCP server as itself, with no secret for the developer to store. Using them on the Claude API starts with an access request at https://claude.com/form/workload-authorization-grants.

Self-hosted Claude Managed Agents gained the grants in beta on December 9, 2026. There, your server can get an OAuth access token for each agent in place of a token that you supply, and agents can then call MCP servers that an authorization server protects.